Windsor.ai for Local Business, a plugin in the Claude marketplace, reports on Google Business Profile data. According to its listing, the reports include views on Search and Maps, calls, direction requests, website clicks and bookings. They also show the search keywords that find each location. Alongside those figures, the plugin reports reviews, ratings and reply rates.